Claude connectors are built on the Model Context Protocol, abbreviated MCP. A developer who has an MCP server and wants it listed in Claude's directory of connectors can submit it directly in Claude. Anthropic announced this in-app submission on June 8, 2026, in the same post that introduced a dashboard for monitoring how published connectors perform across Claude products.